**How far does an `org:admin` token reach if it's tied to one workspace?**

*Reviewing access for our Claude Workload Identity Federation (WIF) automation. The token has a workspace binding, so I listed its reach as that workspace only.*

Change that entry to the entire organization. The Admin API endpoints for WIF service accounts, issuers and rules disregard any workspace binding, and the `org:admin` scope they require grants organization-wide access.

The restriction lies in who can hold the scope. Anthropic grants `org:admin` only to users and service accounts that have the admin role. Each WIF management request must present an OAuth bearer token carrying that scope, so your review should list which admin users and admin service accounts can obtain one.